Placeholder lines like "see model for data" or "details would be included here" leave an initiation report without the content it was supposed to contain. To prevent them, Claude is told to write out each part of the report completely, pull in all tables, embed all charts and spend as many tokens as the work requires. The warning heads the list of common pitfalls in the Task 5 reference of Anthropic's initiating-coverage skill (anthropics/financial-services repository), which ranks length-driven shortcuts as the most common mistake and says many reports fail that way.